An organization that wants a metric computed the same way every time Claude analyzes its Databricks data can put the calculation into code that Claude runs. An example private equity firm does this for normalized EBITDA with `calculate_normalized_ebitda()`, which removes one-time costs and normalizes owner compensation. Proprietary metrics and company-specific logic are then applied uniformly across analyses. Teams with standardized metrics should consider defining them this way, as custom Unity Catalog Functions, often shortened to UC Functions.